**The two-branch prompt for Claude Tag**

A two-branch prompt tells Claude Tag in Slack what to deliver if a task can be done and what to deliver if it can't. This example is meant to be attached to a forwarded Slack message:

```text
@Claude investigate this. If it's something we can fix, open a draft PR; if not, post who owns it and why it's theirs.
```

One branch ends in a draft pull request. The other ends in a post naming the owner and the reason. Either way, the investigation returns something useful.